Months ago, Tomás, a bookkeeper, gave Claude Cowork some standing directions for his client work, including a very formal writing style. His account now has chat and Cowork merged into one conversation, and he wants to find those directions and decide whether they still suit casual questions about recipes or travel.

The place to look is **Instructions for Claude**, found under **Settings > Your Claude**. In the unified Claude experience, this setting holds the preferences that apply to every conversation. What Cowork called **Global instructions** is part of this same setting.

Since the setting reaches all of his conversations, Tomás should read through it and confirm that the instructions are what he wants. Steps that matter for only one kind of task, such as formatting a weekly report, fit better in a skill, which Claude follows whenever that task comes up.